At a 3D-printing farm, an agent adjusts slicer profile files and runs shell commands, and the developer wants each action to pass through the farm's dashboard first. With the Claude Agent SDK, a `PreToolUse` hook did this. After moving to Claude Managed Agents (beta), the developer set the built-in tools to `permission_policy: auto`, and now the dashboard shows only a fraction of the activity.

That is how `auto` works. The server evaluates each call, and a call that it evaluates as safe runs without ever reaching the client. To review every built-in tool call, as a `PreToolUse` or `PostToolUse` hook might, set the per-tool `permission_policy` to `always_ask`. Calls then pause for approval, and the client answers by sending `user.tool_confirmation` events. Choose `auto` only where it is acceptable for the dashboard to miss the calls that the server considers safe.